The watcher job for a news-digest app lists `review-cases/` in Google Cloud Storage every few minutes and always gets nothing back, even though a teammate can see a request from Anthropic in the bucket.

The job is looking one level too high. For Enterprise Frontier Safeguards (beta) on Claude Platform, a Google Cloud Storage Case bucket set up with the Terraform file from the Claude Console puts every path inside a folder named after your Anthropic organization ID. Safety Cases (requests to investigate a set of messages) and Safety Notice files are therefore under these prefixes:

```
<organization ID>/review-cases/
<organization ID>/review-notices/
```

To get alerts, list both on a schedule with the `Objects: list` method of the JSON API, and alert on each new object. Adding the organization ID folder to the job's two prefixes fixes it.